**`QueryEngineTool` and `ToolMetadata` in LlamaIndex**

`QueryEngineTool` wraps a query engine as an agent tool, and `ToolMetadata` gives that tool a name and description. Both are imported from `llama_index.core.tools` in the Claude Cookbook's LlamaIndex ReAct agent tutorial (March 2024, Python). A list of these tools goes to `ReActAgent.from_tools`, the same call the tutorial uses for function tools. Here `lyft_engine` is a query engine over Lyft's 2021 10-K filing and `llm` is the Claude LLM object.

```python
from llama_index.core.agent import ReActAgent
from llama_index.core.tools import QueryEngineTool, ToolMetadata

query_engine_tools = [
    QueryEngineTool(
        query_engine=lyft_engine,
        metadata=ToolMetadata(
            name="lyft_10k",
            description=(
                "Provides information about Lyft financials for year 2021. "
                "Use a detailed plain text question as input to the tool."
            ),
        ),
    ),
]

agent = ReActAgent.from_tools(query_engine_tools, llm=llm, verbose=True)
```